**Two `type` fields in one Claude `Activity` record. Which is which?**

In the Compliance API Activity Feed, the top-level `type` names the event, and `actor.type` describes who acted. In this example a `user_actor` shows `email_address`, `user_id`, `ip_address`, and `user_agent`:

```json
{
  "id": "activity_01DeFgHjKmNpQrStUvWxYzAb",
  "created_at": "2026-04-10T08:09:10Z",
  "organization_id": "org_01Wv6QeBcDfGhJkLmNpQrSt8",
  "organization_uuid": "abcdef01-2345-6789-abcd-ef0123456789",
  "actor": {
    "type": "user_actor",
    "email_address": "user@example.com",
    "user_id": "user_01TuVwXyZaBcDeFgH2JkLmN4",
    "ip_address": "192.0.2.34",
    "user_agent": "Mozilla/5.0..."
  },
  "type": "claude_chat_created",
  "claude_chat_id": "claude_chat_01CdEfGhJkMnPqRsTuVwXyZa",
  "claude_project_id": "claude_proj_01KGp4eZNug9ri4kE35RSppq"
}
```

The event here is `claude_chat_created`. Alongside the actor, this record carries its own `id`, a `created_at` timestamp, the `organization_id` and `organization_uuid`, and the `claude_chat_id` and `claude_project_id` of the chat and project involved. Read the outer field to sort events by kind and the nested object to attribute them.